**Design note: an EFS onboarding tool for customers with their own Amazon S3 buckets**

This tool helps our staff set up Enterprise Frontier Safeguards (EFS) on Claude Platform for customers who hold their own buckets.

**Security review.** Customers can read each role's full policy in the copies of the seven-role CloudFormation template and the Terraform file in Anthropic's documentation. We label these as review-only. They show `o-xxxxxxxxxx` in place of Anthropic's AWS organization ID, so a deployment from them fails **Test setup**. Nobody deploys them or lifts a trust policy from them, whatever their headers say about deploying.

**Deployment.** The customer runs only the file from the **Create in AWS** step of the Claude Console's **Connect storage** dialog box. Its commands come with our organization ID and the customer's user profile ID already included.

**Lookup.** To show a customer's registered buckets, the tool lists them through the Admin API with the Python SDK's beta namespace:

```python
client = anthropic.Anthropic()

storages = client.beta.organization.external_storage.list(
    user_profile_ids=["uprof_011CZkZCu8hGbp5mYRQgUmz9"],
)

for storage in storages:
    print(storage.id)
```

**Porting.** The raw filter is `user_profile_ids[]`. TypeScript and Ruby share Python's `user_profile_ids`. A rewrite would use `UserProfileIDs` in Go, `UserProfileIds` in C#, `userProfileIDs` in PHP, `.addUserProfileId()` in Java or `.user_profile_ids()` in Rust. Shell scripts that use the CLI pass `--user-profile-id`.